# The two telemetry categories in Claude Desktop on 3P

Claude Desktop on third-party (3P) is the desktop app configured with an inference provider such as Google Cloud's Agent Platform, Amazon Bedrock, or Microsoft Foundry. Its telemetry to Anthropic falls into two categories, each with its own managed-configuration key. Neither category carries prompt or response content.

**Essential telemetry** describes failures and speed. It has three parts: crash reports, error stack traces, and performance timings. Each report holds diagnostic metadata, namely the app version, the OS, the error type, and redacted stack frames. Reports are tagged with an organization ID, and an administrator who sets `deploymentOrganizationUuid` lets Anthropic support find the issues that the organization reports. The key for this category is `disableEssentialTelemetry`.

**Non-essential telemetry** describes how people use the product: feature adoption, session counts, and UI interactions. Anthropic uses it to understand Claude Desktop usage in aggregate. From Claude Desktop 20.3155.0, it can also include a new user's answer to the question about what kind of work they do. On two providers, Claude Platform on AWS and Claude Models on Google Cloud (Anthropic managed), Anthropic can link usage metrics to the organization's workspace. The key is `disableNonessentialTelemetry`, and with it set to `true`, no product analytics leave the device.

Both keys default to `false`, so both categories are on. A bootstrap server, which supplies the app's configuration in its response, reverses this: each key counts as `true` until the response sets it. Product analytics depend on both keys and are sent only when the two are `false`.